Read-aloud permission, partner reading and echo reading are the fluency-supporting structures given priority, together with comprehension scaffolds, for below-level students in grades 3–5. The reasoning is that such students typically decode words accurately enough but not automatically, so working memory is taxed and comprehension suffers. That profile is called a fluency ceiling, and it is the default for grades 3–5 in the ELA (English language arts) reference of Anthropic's `k12-lesson-differentiation` skill.